Remember, a memory plugin for Claude Code, includes two kinds of code. A Python-based processing pipeline carries out extraction, summarization and consolidation of session content. Shell scripts handle orchestration, meaning the coordination of those steps, and they come with built-in locking and cooldowns. Together these parts turn conversations into the plugin's tiered daily logs.